**I keep seeing a plugin called claude-code-setup mentioned. What is it actually for, and where does it live?**

The Claude Code Setup plugin analyzes a codebase and recommends Claude Code automations tailored to it, such as hooks, skills and MCP servers. Hooks are automatic actions, skills are packaged expertise, and MCP servers are external integrations. You can find it in the folder `plugins/claude-code-setup` of the GitHub repository anthropics/claude-plugins-official. That repository's `/plugins` directory holds the internal plugins that Anthropic develops and maintains. The plugin's README names Isabella He as its author and sums up its purpose as "Analyze codebases and recommend tailored Claude Code automations - hooks, skills, MCP servers, and more."